**Q: Inherited a nightly job that prunes Docker volumes on every host. One host runs self-hosted Claude Managed Agents under Compose. Keep it there?**

Take that host off the job. Pruning volumes on this stack can delete files that belong to live sessions.

When space runs low, remove session volumes with the cleanup command, run from the directory holding `docker-compose.yml`:

```bash
docker compose exec sandbox cma-clean-workspaces now
```

It removes the volumes of sessions that are archived or past the idle limit, and their files are gone permanently. Beforehand, copy what you need from those sessions, archive finished ones from your API client, and export `COMPOSE_PROJECT_NAME` if your project name is custom. If the disk is already full, follow full-disk recovery.